**Getting the six standard tools for a self-hosted session**

Six tools make up the standard set for self-hosted sandboxes in Claude Managed Agents (beta): `bash`, `read`, `write`, `edit`, `glob` and `grep`. The SDKs ship implementations of them, and one function call returns them all once you have an `AgentToolContext`, the execution context for tool calls. Pass that context to the function for your language:

- Python: `beta_agent_toolset_20260401(env)`
- TypeScript: `betaAgentToolset20260401(ctx)`
- Go: `agenttoolset.BetaAgentToolset20260401(env)`